*Asked by a backend developer:* My cost spreadsheet assumes cached prompt reads are always 10% of input. It's off for Sonnet 5.5. Where's the authoritative rate card?

**Answer:** That assumption is the bug, because the price of a prompt caching read differs by model. On Claude Sonnet 5.5 a cache read costs $0.10 per million tokens (MTok), which is 5% of its $2 / MTok input price. Some other models use 10% or 2.5%.

The full price list for Claude models is the Claude Platform Pricing page:

https://platform.claude.com/docs/en/about-claude/pricing

It covers batch discounts as well as prompt caching rates, so both parts of your spreadsheet can come from it. For Claude Sonnet 5.5, Batch API requests get a 50% discount on input and output.